**Avoiding an incomplete plugin inventory**

A paging loop that stops at the first empty or partly filled page can miss plugins in a Claude Enterprise organization. The correct stopping test is that the `next_page` cursor is `null`. Callers using the PHP SDK or cURL write that loop themselves, sending each `next_page` value as `page`. Other SDKs' list iterators keep going on their own, and so does the CLI unless it runs with `--format raw`. The endpoint that can produce such pages is List plugins in the Plugins API.